A design review at a garden center chain stalls when someone asks what the vendor actually takes care of once Claude can reach the plant-stock server. The developer wants a short, accurate list for the slide.

Under the shared responsibility model for Claude Enterprise MCP tunnels, Anthropic owns three tasks:

1. It restricts tunnel access so that only Anthropic can send requests.
2. It validates your server certificate against your certificate authority (CA) before sending requests to your proxy.
3. It sends Claude's requests only to tunnels that your organization owns.

The slide should carry a caveat on the first item. A system between Anthropic and your proxy can still inject its own requests despite the access restriction, so each MCP server must authenticate its callers. Requiring OAuth on those servers sits on the garden center's side of the split.